A museum's exhibitions coordinator, Tobias, asks IT to clear out Claude's setup in the Slack channel for a show that has closed. Then he remembers a schedule that Claude published from that channel and asks whether it will survive.

It will not. IT would use the Claude API's beta Remove Slack Channel endpoint for Claude Tag, `DELETE /v1/organizations/claude_tag/slack_channels/{id}`, and the deletion happens in two stages. The channel's stored settings and its Bundle Targets are deleted at once. Then, in the background, Claude Tag deletes the channel's sessions and their transcripts, its memory, its routines and the artifacts published from it. A published schedule of that kind falls in the last group. None of these items can be restored, so Tobias should copy what he needs before IT sends the request.